**Need the install commands for PortAudio on Mac and Ubuntu, for the ElevenLabs + Claude voice assistant.**

Each platform takes one line that installs both PortAudio and FFmpeg. The ElevenLabs <> Claude cookbook in anthropics/claude-cookbooks gives these commands for fixing PortAudio import errors or audio playback failures in its voice assistant.

On macOS:

```bash
brew install portaudio ffmpeg
```

On Ubuntu or Debian:

```bash
sudo apt-get install portaudio19-dev ffmpeg
```

The package name differs between the two: macOS uses `portaudio`, while Ubuntu and Debian use `portaudio19-dev`. After either command, the cookbook has you reinstall the Python dependencies with `pip install -r requirements.txt`.